**Q: I have a customer's OAuth access token from Claude Linked billing. Does it go in `x-api-key` like an API key?**

It doesn't. In Linked billing (Claude Platform OAuth beta), the customer's token takes the place of your operator service account's credential, and over raw HTTP it travels as a bearer token in the `Authorization` header, with no `x-api-key` header at all. With the `ant` CLI, set `ANTHROPIC_AUTH_TOKEN` to the token for the command. In the Anthropic Python SDK, pass it as `auth_token` when you build the client:

```python
import anthropic

client = anthropic.Anthropic(auth_token=customer_access_token)

message = client.messages.create(
    model="claude-opus-5-6",
    max_tokens=1024,
    messages=[{"role": "user", "content": "Hello, Claude"}],
)
```

Here `customer_access_token` holds the token you stored for that customer.